Zipping an array of prompts with the entries of a Claude API Message Batch can attach an answer to the wrong prompt, as `results_streaming` may return entries in any order. A Ruby program should keep its prompts under the same labels it gave the requests and look each one up as entries arrive. The label that the Claude Ruby SDK carries from request to result is `custom_id`.

```ruby
prompts = { "request-1" => "Summarize climate change impacts" }

client.messages.batches.results_streaming(batch.id).each do |entry|
  puts "#{prompts[entry.custom_id]} -> #{entry.result.type}"
end
```